**Field guide: identifying a Claude deployment on Google Cloud from three kinds of evidence**

Claude reaches Google Cloud in two forms: Claude Models on Google Cloud (Anthropic managed), which Anthropic operates, and Claude on Vertex AI, which Google operates. A diagram labelled only "Claude Models on Google Cloud" could mean either, so look at the evidence instead.

**Evidence in code.** The Anthropic-managed client has `GoogleCloud` in its name; Python and TypeScript call it `AnthropicGoogleCloud`. Go spells it in lowercase, as in this specimen:

```go
client, err := googlecloud.NewClient(ctx, googlecloud.ClientConfig{})
```

The line passes a context and a config, and receives a `*googlecloud.Client` together with an error. These Google Cloud clients are in beta. Vertex AI code instead shows `Vertex` in the client name, as in `AnthropicVertex`, or `vertex` in Go.

**Evidence in traffic.** Requests to `claude.googleapis.com` belong to the Anthropic-managed platform. A host with `aiplatform` in it, for example `aiplatform.googleapis.com`, belongs to Vertex AI.

**Evidence in permissions.** The IAM roles `roles/claude.admin`, `roles/claude.user` and `roles/claude.viewer` mark the Anthropic-managed offering. Vertex AI relies on Google's own roles for that service.

**Why the identification matters.** Vertex AI has endpoints, a request format and a feature set of its own, so advice that fits `AnthropicVertex` may not fit `AnthropicGoogleCloud`. When no code, traffic or role is available and the owner says only "Google Cloud", ask which of the two they use.